**How to start asking Claude about Celayix workforce data**

This how-to covers the Celayix plugin from the Claude marketplace, which links an LLM to the hosted Celayix MCP server.

1. Generate a Celayix MCP token. The token comes from the Celayix Token API, and it is the credential the plugin uses.
2. Add the plugin with the "Add to Claude" button on its marketplace listing.
3. Authenticate once with the Celayix MCP token. No further sign-in step follows for individual tools, because sessions are generated automatically and no per-tool login is required.
4. Ask questions in natural language. Celayix offers "show shifts for next week" and "who are our active customers?" as examples of the kind of request the plugin is meant for.

Behind those questions sit eight tools that the plugin exposes:

```
read_employees
read_shifts
read_customers
read_sites
read_services
read_shift_log
read_time_off_requests
read_qualifications
```

Every tool name begins with `read_`. The single authentication in step 3 covers all eight, so moving from a question about shifts to a question about customers does not call for another login. The only credential work for the user is creating the token through the Celayix Token API and supplying it that one time.